**Pre-filling assistant responses and extended thinking on Claude Sonnet 5.5**

Pre-filling means that the developer supplies the beginning of the assistant's response for Claude to continue. It is not available when using extended thinking on Claude Sonnet 5.5 through the Claude API. Extended thinking is the feature in which Claude reasons step by step before it gives a final answer, and on Claude Sonnet 5.5 its adaptive form is the default even when the `thinking` parameter is omitted.